Writing notes for a ski-conditions bot, a developer wants to record what Claude Haiku 4.5 actually works from once a skier sends a second question. The stored history has two assistant messages, each opening with a thinking block (Claude's reasoning): one before a snow-report tool call, one before the written answer.

Claude Haiku 4.5 strips thinking from finished turns, and the skier's new text message finishes the turn. The bot sends these assistant messages to the Claude API:

```text
Assistant: [thinking 1] [tool_use]
Assistant: [thinking 2] [text]
```

They are processed as:

```text
Assistant: [tool_use]
Assistant: [text]
```

The tool call remains and the answer remains, each without the reasoning that preceded it. The bot doesn't have to make this edit itself, since the model sets which blocks stay. The notes should add that prompt caching misses from the spot where `[thinking 1]` stood.